Claude Cowork differs from a chat window in agency, according to Anthropic's guide on deploying Claude across an organization. In Cowork, Claude holds context across the whole task, so the user does not re-explain the brand voice, the data schema or the approval process on every turn. The guide adds that Claude moves between the spreadsheet, the slides and the memo the way a colleague would.